Across the Sonnet and Haiku families, platform coverage for Messages API classifier refusals has a single gap. Such a refusal comes from a safety classifier and carries the `stop_reason` value `refusal`. The gap lies on Amazon Bedrock, which should not be confused with Amazon Bedrock (bedrock-runtime), where the model in question is listed. The two models with no gap anywhere are Claude Sonnet 5.5 and Claude Haiku 5.5, and the one missing from Amazon Bedrock is Claude Sonnet 5.6.